**I'm writing the parser before I've run anything. When a user's message comes down the event stream of a Managed Agents session on Amazon Bedrock, what does it contain?**

Anthropic's example 200 response for Stream Events (Managed Agents beta, Amazon Bedrock) shows exactly that event. You recognize it by `"type": "user.message"`, and it carries four more fields: `id`, `content`, `sent_by` and `processed_at`.

```json
{
  "id": "sevt_011CZkZGPp1iBcp4kaQSihUm",
  "content": [
    {
      "text": "Summarize claim 2291.",
      "type": "text"
    }
  ],
  "sent_by": {
    "arn": "arn:aws:iam::111122223333:role/ExampleRole",
    "role_id": "AROAEXAMPLEID",
    "type": "role_actor"
  },
  "type": "user.message",
  "processed_at": "2026-03-15T10:00:00Z"
}
```

The example's event ID begins with `sevt_`, and `processed_at` is a timestamp, here `2026-03-15T10:00:00Z`. A user message is only one of many event types in the stream, so check `type` before reading the other fields.